**What client timeout makes sense for list requests to a self-hosted Managed Agents server?**
*Mine is 30 seconds, and under heavy traffic I never see a server response.*

Under load, a self-hosted Claude Managed Agents server can hold a list request for up to 60 seconds before it returns a `529` error. A 30-second timeout can give up before that response arrives, so allow more than 60 seconds if you want to read it. The `529` response carries a `retry-after-ms` header, and you should retry after the time it gives. You can also lower the load on the server by requesting smaller pages or by sending fewer requests at once.